To learn why deals are won and lost, a product team can follow reasons over time and ask whether they are shifting, break deals out by type (enterprise against SMB, new business against expansion, one industry vertical against another), and narrow everything to the top 3-5 reasons behind wins and losses. Those analysis steps come from the win/loss methodology in competitive-brief, a skill that Anthropic publishes in its product-management plugin within the anthropics/knowledge-work-plugins repository on GitHub.